To allow no channel plugin at all to push messages into an organization's Claude Code sessions, an administrator can give the channel allowlist zero entries, writing `"allowedChannelPlugins": []` in `managed-settings.json`. Omitting the key would not achieve this, since Claude Code then applies Anthropic's default allowlist. The block has a gap to keep in mind: a plugin that a user loads with the `--dangerously-load-development-channels` flag is not stopped by the empty list.